A Claude Tag session might survive an edit to its Slack workspace's settings and then end as soon as another message reaches it. This delayed ending can happen in channels that inherit their guest rules from the workspace: the edit itself stops nothing right away, and the next incoming message is the point at which a session can end. The kind of edit involved is a change to `guest_policy` on the workspace, in the Claude Tag API, which is a beta for Claude Enterprise organizations only.